A solutions consultant is connecting a property management company's in-house customer system to an embedded contact center panel. The panel is on the page, yet her code never hears from it when something happens inside.

This matches "Smart Embed Events Not Received" in the Zoom Contact Center web troubleshooting guide of the partner-built Zoom plugin, found in Anthropic's knowledge-work-plugins repository. The guide traces the problem to the postMessage listener, the code that receives messages sent to the page: its filtering by origin (where a message comes from) and by type (what kind of message it is) is either missing or incorrect.

To fix it, the guide says to implement strict message handling and to respond to the required init and search events. The consultant corrects the listener's origin and type checks, then makes sure her code answers both of those required events.